Warehouse supervisors use a chat assistant with two custom tools. `check_bin` reads a shelf count in about two seconds. `reconcile_stock` compares a whole site against the ledger on another system and takes ten minutes. The developer is tempted to handle both the same way.

On the Claude Messages API, running time should decide. Async tools let the application answer a call at once with a `tool_result` marked `status: "running"` and send the real outcome in a later `tool_result`. They are meant for custom tools that take minutes, such as a build, a test run or a job on another system, so `reconcile_stock` qualifies. The wait tool also has to be declared in `tools`.

`check_bin` should keep an ordinary result. For a tool that returns in seconds this is simpler, because a result sent later usually costs another request and a response.